Samir is writing a chat client for his accounting firm's internal servers, and he adds a check on what each tool is called. He invents a pattern based on the names his own team uses. A week later, a partner's server connects and his client rejects several of its tools.

The Model Context Protocol (MCP) specifies a format for tool names, and that format is the one to check against. An MCP client, including a Python one modeled on the "Build an MCP client" tutorial (Python MCP SDK 2.4.0 or higher), can validate tool names according to it. A tool name that conforms to the specified format should not fail validation by an MCP client.

Samir therefore compares his pattern with MCP's format and removes any rule that turns away conforming names.